Claude Desktop on Amazon Bedrock is the Claude desktop app pointed at a customer's own Bedrock. Anthropic says the result is that prompts and outputs stay inside the customer's AWS boundary. The deployment is one of four paths to running Claude on AWS that Anthropic presents in its webinar "Enterprise Transformation with Claude on AWS: Paths to Production".